**I'm new to this. My baseline scores jump all over the place between repeated runs, but my last prompt change scored higher than the baseline. Can I count that as progress?**

Not yet. Each repeated run of the eval is a rep, and when the baseline's per-rep scores swing widely, a "win" can't be distinguished from variance. Your higher score might be the same swing you already see with nothing changed. For hill-climbing a Claude-powered app (the loop of editing it and re-running a fixed eval), you want low run-to-run variance at small rep counts. There are two fixes: raise the number of reps, or pick a calmer slice of the eval to climb on. Continuing to edit against the jumpy baseline would be chasing noise.